**Naming the workspace in an AWS session stream request**

The URL for streaming a Managed Agents session's events (beta) on Claude Platform on AWS holds a region and a session id, but no workspace. Google Cloud (Anthropic managed) puts the workspace id in the URL path, whereas the AWS example request to the Stream Events endpoint sends it as a header alongside the SigV4 signing options. That header is `anthropic-workspace-id: $ANTHROPIC_AWS_WORKSPACE_ID`.